**Automatic deletion of idle conversations in Claude for Government**

An administrator who wants unused Claude Desktop conversations to disappear automatically has no control for that in Claude for Government. Nothing on the Config page does it. The available route is manual: each user can remove inactive chats and Cowork tasks in bulk. Other Claude Desktop deployments have session retention keys, `chatSessionRetentionDays` among them, but those keys don't apply here and don't belong in a Claude for Government configuration profile.